**Q: Load balancers explain why MCP over HTTP should be stateless. Why did STDIO have to change too?**

SEP-2575, the Model Context Protocol proposal titled "Make MCP Stateless" (created 2025-06-18, now Final), rests on the principle that the transport should be nothing more than an implementation detail. Stateless here means that every request is self-contained and can be understood without session state kept from earlier requests. The authors argue that when one version of a protocol supports functionality that doesn't map cleanly onto another version, you really have two different protocols. A stateful STDIO transport alongside a stateless HTTP transport would create exactly that split, so the proposal applies statelessness to STDIO as well as HTTP. The SEP records the design as accepted; the current MCP specification is the authority on requirements.